# Plan review: a draft connector rollout for Claude Enterprise

The draft under review covers connectors, the links through which Claude reaches other applications. It reads:

> 1. Wiki: read-write for all groups.
> 2. Custom connector: approve as requested.
> 3. If write access causes trouble, switch it off quietly.
> 4. Claude Code network access: handle some other time.

**Line 1: rework.** Each connector needs a decision about which groups get it and how deep the access goes, read-only or read-write, per tool. That is a risk judgment, and the draft skips its test: whose work needs write access every week? A write grant means Claude can change the wiki on members' behalf, and the risk then sits with the risk owner who accepted it. No such owner is named here. In Cowork, a member still confirms each write unless Allow "Always allow" for connector tools is on.

**Line 2: hold.** A custom connector is built and added using remote MCP, and MCP is the open standard behind connectors. The approver should understand how it is built and added in order to know what is being approved.

**Line 3: reject.** The draft treats narrowing as harmless. Widening access costs members nothing, but revoking write access or removing a connector breaks the workflows members built on it. Any access change should be announced so that members know about it.

**Line 4: bring forward.** Claude Code's network reach belongs in the same conversation as the connector list. It is governed by the allowed domains of the sandboxed Bash tool's sandbox, which are set in Claude Code's managed settings. The platform lead owns those settings and should join the discussion.